Using a second AI as a checker was one of the verification methods recorded in Anthropic's Education Report "How people check Claude's work." Among the 129 Claude Academy participants interviewed, 10 accounts described having a second AI review the first AI's output on nuanced knowledge work tasks. The report counts another AI as one form of external check, alongside source documents, official docs, a person's own data, and other people.